A museum's digital collections lead, Amara, has let her cataloguing agent in Claude Managed Agents split up its work. She wonders who does the delegated pieces, and whether new helpers will pile up among her saved agents.

In the beta Agents API, an agent with subagents enabled can spawn session threads, and every thread runs one of two kinds of agent. The first is a predefined agent, meaning a saved agent that appears in the `predefined_agents` list of the subagents configuration. The second is an inline agent, which the agent defines itself at the moment it spawns the thread.

Inline agents are not saved, so they will not accumulate among Amara's saved agents. When she wants a thread to be able to run a particular helper that she has already saved, such as her image-description agent, she names it in `predefined_agents`.